**Q: I'm a bit nervous about letting an AI touch my documents. A friend told me the Desktop Steward plugin for Claude checks with you first and lets you reverse things. Did she get that right?**

She did, going by the plugin's own description in the Claude marketplace. Desktop Steward, which lets Claude work on your files through the Desktop Steward app on your computer, is presented as doing so "safely," and the listing states two safeguards: "Asks before anything risky, every change can be undone." Note the difference in scope. The promise to ask applies to risky actions, while the promise of undo applies to every change. Both statements are claims made by the listing itself.